**Finding group membership when Entra tokens carry no groups**

Some Entra tenants issue tokens without a `groups` claim. That matters for Anthropic's Python reference server for the Claude in Office `/bootstrap` endpoint, because the claim is where it learns which groups the caller belongs to. For such a tenant, the README's fix is to query the organization's internal directory instead. The code to replace with that lookup is the `groups = ...` line in `app.py`.